**Lines to keep when starting a runner on a VM**

If you adapt the way a Claude Code runner starts on a Linux VM behind the self-hosted Agent Proxy, a public beta feature, don't remove `TemporaryFileSystem=/run:ro`, `RestrictAddressFamilies`, or any `SystemCall*` line. They are required alongside the runner egress rule, the outbound nftables rule that limits the runner's user to the proxy. All three come from the example runner unit, which is the unit to start the runner with.